**An approval prompt for new access**

Suppose an organization owner receives a GitHub request to raise an app's Actions access from read to write. With read access the app can view workflow runs and logs, and with write access it can also re-run workflows. Nothing changes while the request waits: the existing permissions remain in force until the owner approves. For an install that isn't at the organization level, the account owner gets the prompt. Requests like this come from the Claude GitHub App, which backs the Claude Code GitHub Action, and they may appear ahead of the feature that will use the permission.